Amara switched careers at fifty and taught herself to code. Before joining a discussion on anthropics/claude-tag-plugins, the GitHub repository of plugins that connect @claude to SaaS services, she wonders whether a beginner her age will be treated fairly.

The pledge that opens the repository's Code of Conduct names both of her concerns. Members, contributors and leaders pledge to make participation "a harassment-free experience for everyone," regardless of age, body size, visible or invisible disability, ethnicity, sex characteristics, gender identity and expression, level of experience, education, socio-economic status, nationality, personal appearance, race, religion, or sexual identity and orientation. Age, level of experience and education all appear there. The same people make a second pledge, which Amara shares once she takes part: to act and interact in ways that contribute to an open, welcoming, diverse, inclusive and healthy community.